**I passed the beta string for resumption and nothing else. A colleague says I've only done half the setup. True?**

Your colleague is right. Resumable Messages, a beta feature of the Claude API, need the beta header `resumption-2026-10-08` and the request field `"resumption": {"type": "enabled"}` together. In the Python SDK, the header goes in `betas`:

```python
with client.beta.messages.stream(
    model="claude-opus-5-6",
    max_tokens=32768,
    messages=[{"role": "user", "content": "Write a 20,000-word guide to SQL indexes."}],
    resumption={"type": "enabled"},
    betas=["resumption-2026-10-08"],
) as stream:
    response = stream.get_final_message()
```

This opening request of the turn has no token. A token appears only after a response pauses, and each resuming request then carries it as `resumption.token`, for example `{"type": "enabled", "token": resumption.token}`.